# Reading status codes from Compliance API deletes

The same HTTP status can mean different things depending on which Compliance API endpoint returned it and which kind of project is involved. This card covers Claude Enterprise organizations calling with a Compliance Access Key. A project's `is_coordinated` field is `false` for a classic project and `true` for one in the new projects experience.

## Delete project, classic project

A **409** means chats are still attached:

```json
{
  "error": {
    "type": "invalid_request_error",
    "message": "The \"claude_proj_01KGp4eZNug9ri4kE35RSppq\" project cannot be deleted as it has chats attached to it. Delete or detach all chats, and try deleting the project again."
  }
}
```

## Delete project, new projects experience

- **200:** The project is gone.
- **403:** Organization settings refused the delete.
- **409:** Sessions block the delete, and nothing was deleted.
- **Timeout, 429, or 5xx:** The delete may be partial and falls under the retry rules. Repeat with backoff after a timeout or 5xx, and wait at least `retry-after` seconds after a 429. An `x-should-retry: false` header overrides both: do not repeat the call.

## Get project details, used as a check

When the final delete call on a new-experience project returned anything but 200, query the project with a key that has the read scope and covers the project's organization.

- **The project comes back:** It has not been deleted yet.
- **404, after a read such as List projects returned it just before the delete:** It is usually gone.
- **403, or any other 404:** The response settles nothing either way.

## Delete file

A **404** is returned for a file that is already deleted. This is a normal result when passing collected `claude_file_` IDs of files Claude gave a user, which you can do before or after deleting the chat. A successful call removes the file even where another chat or project uses it.